**Memo to the platform team: readiness for Claude Models on Google Cloud (Anthropic managed)**

**Request.** Our product teams want Claude spending to arrive through Google Cloud Marketplace and want Google Cloud IAM to control access, with Anthropic continuing to operate the API. Claude Models on Google Cloud (Anthropic managed) meets all three conditions. Services reach it through a Google Cloud project and sign in with Google credentials.

**One-time setup.** Three things must exist before anyone sends a request:

1. A Marketplace subscription.
2. Two services enabled.
3. An Anthropic organization.

**Language coverage.** SDK clients exist for eight languages: Python, TypeScript, Go, C#, Java, PHP, Ruby and Rust. The `ant` CLI works with the platform too, and it has no client to construct.

**Risk 1: beta status.** Every one of those SDK clients is in beta, and service owners should know that when they plan their rollout.

**Risk 2: SDK upgrades.** The guidance is to run the latest release of each SDK. The newest major versions, however, send API version `2026-10-21`, and that version rejects some requests that older code sends. A service written against an earlier SDK can therefore have requests refused after the upgrade even though its own code is unchanged. Each team should test its existing requests on the new release before rolling out.

**Scope.** This memo does not cover Claude on Vertex AI, the separate offering that Google operates under the name Claude Models on Google Cloud (Google managed).